A researcher studying how often each person talks in team meetings receives all voices from a Zoom call as one combined audio feed. The audio metadata arrives without a userId, so she cannot tell who is speaking. Her code uses `@zoom/rtms`, the SDK that receives Zoom RTMS meeting media, where the audio setting `dataOpt` of 1 means a mixed stream and 2 means separate per-participant streams.

The RTMS SDK quickstart in the partner-built Zoom plugin (anthropics/knowledge-work-plugins) lists a missing userId in audio metadata as a common issue. With a mixed stream, it advises using `onActiveSpeakerEvent` to identify the speaker. That callback fires when the active speaker changes and passes a timestamp, a user ID and a name:

```javascript
client.onActiveSpeakerEvent((timestamp, userId, userName) => {
  console.log(`Active speaker: ${userName}`);
});
```